A freelance C++ developer is building a headless bot for a recruiting agency. It will sit in on interviews hosted by other companies on their own Zoom accounts, and he has to pick one of several credentials for joining.

For bots, the zoom-meeting-sdk-windows skill in the partner-built Zoom plugin for Claude recommends the App Privilege Token, which it abbreviates as OBF. With the Zoom Meeting SDK for Windows, that token is passed as `app_privilege_token` in JoinParam.

The choice matters because of a rule the skill flags as important: beginning March 2, 2026, apps joining meetings outside their account must be authorized. The skill accepts three tokens for this. Besides OBF there are the ZAK token (`userZAK`) and the On Behalf Token (`onBehalfToken`), but OBF is the one it marks as recommended for bots.